The term "workspace limit" on Claude Platform covers two settings that can be customized for each workspace: a spend limit, which caps monthly spending, and rate limits. A workspace is a division of an organization that separates projects, environments or teams. Both settings exist to guard against overuse and to distribute resources fairly. They can hold a workspace under the organization's limits, but they cannot raise those limits.